**Archived thread in an agent session: which activity type?**

Look for `platform_agent_session_thread_archived`. The Claude Compliance API returns it from its activity feed, `GET /v1/compliance/activities`, when a thread within an agent session is archived. The activity names both the thread and its parent: `thread_id` is the thread that was archived, and `session_id` is the agent session that the thread belongs to. The relevant fields look like this, with the others omitted:

```json
{
  "type": "platform_agent_session_thread_archived",
  "session_id": "session_01HX...",
  "thread_id": "thread_01HX..."
}
```

Archiving a whole session is a different event. That one is recorded as `platform_agent_session_archived`, which identifies the archived session by `session_id`.